A subagent or skill in Claude Code can serve as a code reviewer that you write yourself. Either you or Claude can invoke it during a session, and it runs wherever you run Claude Code. Anyone who writes one can use it, whereas Code Review, Claude's reviewer for GitHub pull requests, is for organizations on a Team or Enterprise plan.